**I'm new to this, so bear with me. I'm pulling changes from Google Drive and can't tell when I've reached the end, or what I should save for tomorrow's run.**

Look at which token the response holds. In the Google Drive API v3, a `GET /changes` response contains either `nextPageToken` or `newStartPageToken`, as the endpoint reference in the google-drive plugin of anthropics/claude-tag-plugins describes. When you see `nextPageToken`, more pages remain, so request again with that value as `pageToken`. When you see `newStartPageToken`, you have caught up. That second value is the one to store for next time: tomorrow's run passes it as the required `pageToken` and fetches the changes made since that cursor.